**Q: We want Claude reviewing pull requests. Do we have to build the pipeline ourselves, or is there something hosted? We also have our own cloud agreement we'd like to use.**

A: Anthropic's AI-native SDLC playbook describes two routes. The managed Code Review service is the fastest start: an admin enables it and selects the repositories. The other route is the claude-code-action running in the team's own CI, which the playbook recommends when a team needs control of the pipeline or wants API calls routed through its own cloud agreement. That second case fits yours, with model calls going through AWS Bedrock, Google Vertex or Microsoft Foundry where needed. The playbook adds that branch protection requiring a code owner's approval is also worthwhile.